**Q: Surely I need `jq` to dig the message out of an error response from Anthropic's `ant` CLI?**

No, `ant` shapes errors the same way it shapes successful responses. Where `--transform` extracts a field from a good result, `--transform-error` extracts one from a failure. Try it with an agent ID that doesn't exist:

```sh
ant beta:agents retrieve --agent-id bogus --transform-error error.message -r
```

This pulls out only the error message from the Claude API's response. The method, URL and status of the failed request are written to stderr. Check your version if a script captures the message itself: from `ant` 2.17.0 it also goes to stderr, and in earlier versions it went to stdout.